**Running one test file in the Anthropic TypeScript SDK workspace**

Passing a test path when testing the Anthropic TypeScript SDK does not skip the platform packages. The path narrows the vitest run at the repository root, which goes first, and afterwards the suite of every platform package runs as usual, because extra arguments are not handed on to them. All of this happens inside one pnpm workspace (`pnpm-workspace.yaml`), where `packageManager` is pinned in the root `package.json` and nowhere else. The script in anthropics/anthropic-sdk-typescript that behaves this way is `./scripts/test`, as in:

```sh
./scripts/test tests/lib/parser.test.ts
```